# Diagnosing memory from symptoms: a triage guide

Use this guide when a Claude Managed Agents session on a self-hosted environment has memory stores attached (a beta feature) and memory seems wrong.

**Begin with two views.** The session's event stream lists the agent's memory reads and writes as ordinary tool events. The Claude Console lets you view and edit memories exactly as for cloud sessions, and memory versions and redaction also work unchanged. Comparing the two shows what the agent did and what the store holds.

**Symptom: the work item failed and the session never ran.** Check whether the work item arrived with a `secret` (`Secret` in C# and Go). A worker with memory support enabled fails such an item when the secret is absent and the session has stores, instead of proceeding without memory. If your own code launches the worker, it must forward the secret.

**Symptom: the session runs, the agent knows about its stores, and none are on disk.** Look at how the `EnvironmentWorker` was constructed. A sync interval of `None` in Python (`memory_sync_interval`), `null` in TypeScript (`memorySyncIntervalMs`) or `-1` in Go (`MemorySyncInterval`) turns memory support off. That worker neither downloads nor syncs stores, yet the system prompt goes on describing them. The setting is appropriate only for workers whose sessions attach no stores.

**Symptom: writes appear in the event stream, the Console never shows them, and the directory outlives the session.** Inspect `.anthropic-memory-store` in the store's directory. This marker links the directory to its store. When it has been removed or modified and files remain in the directory, the worker skips syncing it and leaves it behind at the end. Make sure that nothing in the sandbox touches the marker.